Every morning for a week, a mobile app developer sees the same `profile_stale_allow` warning about a very large folder when his sandboxed agent starts on Windows. He expected it to clear itself.

The warning in Anthropic Sandbox Runtime (Windows alpha) marks a profile read entry that a refresh could not remove, leaving the path possibly readable to sandboxed commands. `initialize()` does retry, but within limits: only on those paths, at most every six hours, on local volumes only, and without keeping another starting session out. Each attempt stops after about ten seconds. A tree too large to walk in that time is never cleared at a session start, so its warning stays.

He can retry all stale entries whenever he likes:

```bash
srt-win profile retry-stale
```